Deprecating first, accepting both spellings for a release, adding a state upgrader, narrowing the condition and keeping the old default are the compatible alternatives that reviewers of the Anthropic Terraform provider can offer in place of a breaking change. Whenever such an alternative exists, the reviewer's finding on the break should include it. These five options are listed in REVIEW.md, the review instructions kept in the anthropics/terraform-provider-anthropic repository.